Mariam runs a small bakery and has built a daily production checklist with Claude. It lives as an artifact, the kind of work output Claude makes, such as a chart or a webpage. She wants to know whether it can become a real desktop program that she and her two bakers launch on the shop computer.

Anthropic addressed this on November 24, 2026, when it announced "Install as app." From that date, people could use Claude artifacts to create, run, and share desktop apps. The feature began rolling out in beta in Claude for Mac and Windows, so Mariam would use it from the Claude desktop app on one of those two systems. Because the launch was a beta rollout, November 24, 2026 marks the day availability started to spread. Her checklist can be tried as an artifact first and then installed as a Mac or Windows app.